**Q: Does the month-end close packet list what each employee was paid?**

It does not. The payroll rule in the month-end-prep skill of Anthropic's Small Business plugin is "Totals only, never people." The close packet, the xlsx workbook and one-page PDF exported at the end of the close, carries the month's payroll totals and the count of payroll runs.

Under that rule, no employee name, rate or per-person amount leaves the payroll connector, whether it is Gusto or QuickBooks Payroll. The skill's reason is that those details are payroll data, which belongs in the separate `payroll-prep` skill.